**Q: So I ran a Glean search, found a promising hit, and now I want to open the whole thing. Where's the identifier I need, and what else does Glean tell me about the document?**

Look in the hit's `document` field, which is a Glean Document object. Its `id` is the index-wide document ID, and that is what the `/getdocuments` endpoint takes. The enterprise-search skill's API reference in anthropics/claude-tag-plugins lists the remaining fields as `datasource` (the source app name), `docType` (a datasource-specific type), `title`, `url` and `metadata`. The `metadata` object includes `datasource`, `documentId`, `createTime`, `updateTime` and `author`, among others. This jq filter pulls the IDs out of a search response:

```bash
jq '[.results[] | {title, url, datasource: .document.datasource, id: .document.id}]'
```